# Help-desk replies: "I can't find it in the Claude Console" (Claude Platform on AWS)

These are stock answers to tickets from developers who use the Claude Console through Claude Platform on AWS.

**Ticket: "I need to manage an API key and there's no page for it."**
The Claude Console doesn't offer **API keys** on this platform. Open the AWS Console and go to **Claude Platform on AWS → API keys**. The AWS Console also has a **Workspaces** page, where you can create additional workspaces, rename one, or archive one.

**Ticket: "Please add my teammate under Members."**
**Members** doesn't apply here, because AWS IAM manages access. Your teammate's Claude Console user is provisioned just-in-time, the first time they sign in from the AWS Console. After that sign-in, **Account managed by AWS** appears at the bottom-left of the sidebar, and the Console is scoped to your Claude Platform on AWS organization.

**Ticket: "Where are our Claude Code numbers?"**
The **Claude Code** page isn't available on Claude Platform on AWS. Look on **Usage**, which reports token usage by model, workspace, and dimension and is also where Claude Code usage is viewed.

**Ticket: "I just sent a request and Usage shows nothing."**
Check again shortly. Data can take a few minutes to show up after a request.

**Ticket: "I want to read the prompt behind a failed request in Logs."**
Log entries never include prompts or responses. They hold per-request metadata such as time, model, workspace, token counts, and status. Opening **Logs** takes the Admin role. The page doesn't use the AWS gateway, so IAM action checks aren't applied to it.